Before launch, a developer of a language-learning conversation partner writes an audit script. The app alternates between Claude Fable 5.1 and an older model that can't read Claude Fable 5.1's thinking, so the script inspects only the requests where the model changes, figuring that is where things break.

That script will miss breaks in preserved thinking on the Claude API. Replayed `thinking` blocks face a model check first and a prefix check (is the earlier conversation unchanged?) second. On a switch down, unreadable blocks stop at the model check, so an edit made on that turn is reported only as `model_binding_mismatch`. It surfaces later, on the next Claude Fable 5.1 turn, as a 400 in `"error"` mode or a `prefix_binding_mismatch` drop in `"drop_block"` mode of `prefix_mismatch_behavior`.

The audit needs to scan and measure every turn of each mixed-model conversation, including the turns after a switch.